**Retrospective: four things that held up our Google Cloud KMS key for Claude CMEK**

Our team set out to use customer-managed encryption keys (CMEK) with Claude, which means creating a key in Google Cloud KMS and giving Anthropic access to it. Each delay came from a prerequisite that nobody had checked.

*The Claude organization was only partly ready.* CMEK had been turned on for the organization, and we assumed that was enough. Two more conditions come before any key work: the Compliance API has to be on, and Anthropic has to have approved the organization for Access Transparency. A Claude Enterprise admin should also learn in advance which features turn off or change under CMEK.

*The assigned engineer lacked what the job takes.* Creating key rings and keys and setting IAM policy on them requires `roles/cloudkms.admin` or equivalent. The Cloud KMS API must be turned on as well, and the engineer needs the Anthropic organization ID in hand.

*An organization policy stopped the grant.* Our Google Cloud organization enforces domain restricted sharing, the constraint `constraints/iam.allowedPolicyMemberDomains`, and it blocked access for Anthropic's service account. There are two ways past it: a project-level exception, or allowing Anthropic's Cloud Identity customer ID, which comes from contacting Anthropic. We added the project-level exception.

*Audit logging was still at its default.* A reviewer asked where Anthropic's use of the key would be recorded, and at that point nothing would have recorded it. Cloud KMS Data Access audit logs are off by default, and Cloud Logging captures Anthropic's use of the key only when they are on. We enabled both Data Read and Data Write, a step that belongs before setup starts.